**Does `reference_id` stop duplicate user profiles?**

*I plan to put our database key in `reference_id` and let Anthropic reject a second profile with the same key. Will that work?*

It won't, because Anthropic does not enforce that `reference_id` is unique. Your choice of value is fine, though. On the Claude API's beta Create User Profile endpoint (`POST /v1/user_profiles`), `reference_id` inside `external_user_details` is your platform's own reference for the entity, and the key of the end-user's row in your database is a typical example. It is optional and holds 1 to 255 characters. Anthropic does not interpret the value. The legacy `user-profiles-2026-03-24` and `user-profiles-2026-08-18` beta headers don't accept `external_user_details` and take the top-level `external_id` instead.